A date such as 2024-01-15 can be extracted as a plain string. The Python schema below declares it as `date: str`, next to four other fields for the invoice number, the total, the billed items and the customer.

```python
from pydantic import BaseModel

class LineItem(BaseModel):
    description: str
    quantity: float
    unit_price: float

class Invoice(BaseModel):
    invoice_number: str
    date: str
    total_amount: float
    line_items: list[LineItem]
    customer_name: str
```

Sent to the Claude API with structured outputs, which hold the response to a supplied schema, these five declarations define what comes back. Together they make up the `Invoice` Pydantic model.